# Questions About Computers That Have Their Own Claude Code Managed Settings

Some computers carry Claude Code managed settings while the organization also delivers `hooks` and `statusLine` from the Enterprise Admin Console. The answers below assume Claude Code 2.1.336 or later, managed settings that name the organization, and a computer that accepts the organization's commands.

**Which hooks run?** Both sets. In the terminal and in VS Code, Claude Code runs the computer's hooks and the console's hooks.

**Which status line shows?** The console's, if it sets one. It takes the place of the computer's status line and of the developer's own. With none in the console, the computer's status line shows from Claude Code 2.1.337; earlier versions don't show it even then. The question doesn't arise in the VS Code panel, which has no status line.

**Can telemetry prove that the console's hook is the one loaded?** No. In the organization's OpenTelemetry collector, each hook produces a `claude_code.hook_registered` event with `hook_source`, `hook_event`, and `hook_type`. Filtering on `policySettings` and the hook's event, then listing `host.name`, gives the computers with a managed hook. A hook from the computer's managed settings reports `policySettings` too, and the event doesn't name the program.

**Do execution counts separate the hooks?** They don't. `claude_code.hook_execution_complete` counts every hook for an event together, and the developer's own hooks are included unless the admin sets `allowManagedHooksOnly`.

**Does each count in `num_blocking` mean a hook rejected a call?** Not always. When `onFailure` is `block`, a timeout or a missing program also blocks the call and is counted.